The MongoDB Atlas (Managed MCP) plugin in the Claude marketplace is used by signing in with an Atlas account. According to its listing, a signed-in user can explore data, manage collections, optimize queries, and generate code that follows MongoDB best practices. The plugin also covers the management of Atlas resources, and the examples it names are clusters, projects, database users, and network access.